`claude_user_settings_updated` is the activity in Anthropic's Compliance API feed (`GET /v1/compliance/activities`) that records a user updating their personal settings. Only changes to the following settings are recorded:

- `account_advisor_memory_enabled`
- `analysis_tool_enabled`
- `artifacts_enabled`
- `claude_code_pr_steward_enabled`
- `claude_code_pr_steward_instructions`
- `claude_code_workflows_enabled`
- `cli_op_permissions_enabled`
- `conversation_preferences`
- `cowork_global_instructions`
- `enabled_saffron` (memory, when saved for one organization)
- `google_calendar_integration_enabled`
- `mcp_tools_enabled`
- `past_chat_search_enabled` (when saved for one organization)
- `web_search_enabled`

Older events may also list other settings.